**Mounted drive prompt off, `rm` allowed, Manual mode. Why does `rm -rf build/*` still prompt in Claude Code?**

The asterisk is the cause. Starting Claude Code with `CLAUDE_CODE_DISABLE_MOUNTED_DRIVE_RM_PROMPT=1` silences the prompt reading `Dangerous rm operation on mounted drive path`, but in Manual mode (config value `default`) with an allow rule for `rm`, a removal on a mounted drive path whose target includes a `*` still needs your approval. The prompt you get doesn't carry the mounted drive reason.

You have two ways forward. Approve the prompt, and the command runs as written. Alternatively, ask Claude to name every target explicitly, without a `*`.